Once a second by default, a self-hosted Claude Managed Agents server with room for another turn checks the database for work that is waiting. This polling can be tuned only on servers configured with `store.backend: postgres`. An operator who wants more frequent checks can shorten the gap down to `50ms`, but no further. The interval is held in `scheduler.claim_poll_interval`, which defaults to `1s` and maps to the environment variable `CMA_SCHEDULER__CLAIM_POLL_INTERVAL`.